Victor looks only at the average score at the top of his test output. It tells him that the job-posting prompt he runs with Claude on Vertex AI is underperforming, but not why, so he guesses at fixes.

He is skipping the useful part of the prompt evaluation report. As Claude Academy's course Claude with Google Cloud's Vertex AI explains, most evaluation frameworks generate detailed reports showing how each test case performed. These reports typically contain three things:

- Individual test case results show exactly what the model produced.
- A scoring breakdown explains why certain outputs scored poorly.
- Reasoning gives feedback on what is missing or incorrect.

Victor opens a low-scoring case, reads the generated posting, checks the breakdown for the cause of the low score, and notes which missing elements the reasoning names.